**I opened some files in the Engineering plugin from Anthropic's knowledge-work-plugins repo and keep seeing things like `~~source control`. Is that a formatting bug?**

It is intentional. Files in the Engineering plugin use the pattern `~~category` as a placeholder that stands for whichever tool you have connected in that category. A line that mentions `~~source control` is therefore not tied to one product. It might resolve to GitHub, to GitLab, or to any other version control system that has an MCP server, which is the kind of connector the plugin uses to reach outside tools. The two tildes mark the reference, and the words after them name the category. This convention is explained in `engineering/CONNECTORS.md` in the anthropics/knowledge-work-plugins repository on GitHub.